**I'm grouping Anthropic employee access events by workspace and have always keyed on `workspace_uuid`. Some rows also have no user profile. What am I missing?**

Switch keys first: in the `anthropic_access` activity from `GET /v1/compliance/activities`, `workspace_uuid` (the workspace's ID as a UUID) is deprecated, and `workspace_id` replaces it. `workspace_id` is a tagged ID such as "wrkspc_01HX...", and it is not set when the accessed data isn't attributed to a workspace, so your grouping needs a bucket for records without one. The missing profiles are expected too. `user_profile_id`, a tagged ID such as "uprof_01HX...", appears only when the accessed data was created under a user profile.